**My dev instance of self-hosted Claude Managed Agents uses the `memory` store. Is it worth tuning `store.pool_max_conns` or `store.event_poll_interval` there?**

It isn't, because both apply only with `store.backend: postgres`. Among the database settings, `store.backend` is the single one that is relevant to both stores. The PostgreSQL-only group consists of:

- the four connection strings: `store.database_url`, `store.control_database_url`, `store.listen_database_url`, and `store.migrate_database_url`
- `store.migrate_grant_to`
- `store.pool_max_conns` and `store.event_poll_interval`
- the credential encryption settings: `store.credentials_encryption_key`, `store.allow_unencrypted_credentials`, and `store.credentials_encryption_keys_retiring`

To test pool size or polling frequency, run the instance with `postgres` as its backend.